**Q: With forcing gone on Claude Opus 5.6, how does the model know I want `get_weather`? A full Python SDK call would help.**

You name the tool in the prompt. Claude Opus 5.6 returns a 400 error for `tool_choice` types `any` and `tool`, so the call uses `auto` with strict tool use. Here `tools` is your existing list of tool definitions:

```python
client.messages.create(
    model="claude-opus-5-6",
    max_tokens=1024,
    tools=[{**tool, "strict": True} for tool in tools],
    tool_choice={"type": "auto"},
    messages=[
        {
            "role": "user",
            "content": "What is the weather in Paris? Use the get_weather tool.",
        }
    ],
)
```

The list comprehension makes every tool strict. In real code, `strict: true` belongs only on custom tools whose `input_schema` fits the JSON Schema limitations, for example `additionalProperties: false` on every object. Claude Opus 5.6 might still skip the tool, so handle a response with no `tool_use` block.